**Which executors have the widest choice of advisor?**

The longest list of permitted advisors in the Claude API advisor tool (beta) has 17 entries. By family, they are Mythos (`claude-mythos-5-2`, `claude-mythos-5-1`, `claude-mythos-5`), Fable (`claude-fable-5-2`, `claude-fable-5-1`, `claude-fable-5`), Opus (`claude-opus-5-6`, `claude-opus-5-5`, `claude-opus-5`, `claude-opus-4-8`, `claude-opus-4-7`, `claude-opus-4-6`), Sonnet (`claude-sonnet-5-6`, `claude-sonnet-5-5`, `claude-sonnet-5`, `claude-sonnet-4-6`) and Haiku (`claude-haiku-5-5`). The advisor, named in the tool's `model` field, is consulted for planning by the executor, the model that the request itself runs on. That full list applies when the request's top-level `model` is `claude-haiku-4-5` or `claude-sonnet-4-6`.